**I assumed the file list for a Managed Agents session held only what the agent produced, yet my own input CSV is in there. How should my Java download loop deal with that?**

The listing is broader than outputs. In Claude Managed Agents, `client.beta().files().list` with `scopeId` set to the session also returns the files you mounted into that session. Check each entry's `downloadable()` value and skip those that are not downloadable. With the Anthropic Java SDK, `orElse(false)` treats a missing value as not downloadable:

```java
var page = client.beta().files().list(FileListParams.builder()
    .scopeId(session.id())
    .addBeta("managed-agents-2026-04-01")
    .build());
for (var entry : page.autoPager()) {
    if (!entry.downloadable().orElse(false)) continue;
    System.out.println(entry.id());
}
```

Place your download code after that guard, so that it runs only for entries marked downloadable.